A holding company has three subsidiaries, and its IT lead, Amara, suggests giving each one a separate Claude Enterprise organization for now and combining them "whenever it makes sense." That plan underestimates the cost of changing course. The choice is called organization topology, meaning how many organizations a company runs, and it is one of four Claude Enterprise settings that are hard to undo. Merging or splitting organizations later means re-provisioning every affected member. If Amara combined the three organizations next year, each employee touched by the merge would have to be provisioned again, and dividing a single organization would carry the same burden. She should settle the number deliberately at the start, as part of the Structure & Identity decision that opens the rollout.